**One revenue system per report**

Revenue can be counted twice when the same sale is recorded in two places, as happens when a Shopify order is settled through Stripe and shows up in each. The remedy is to choose a single system for revenue in a given report and to disclose the choice in the summary. The remaining system contributes fees and timing, nothing more. Claude is directed to work this way by the report-builder skill of Anthropic's small-business plugin.